**How many widgets does the Tomorrow.io Weather MCP App have, and what are they?**

There are eight widgets in the Tomorrow.io Weather MCP App, which is listed in the Claude marketplace. Three deal with weather: Weather Forecast, Weather Summary, and Multi-Location Weather. Two report the Air Quality Index, a measure of air quality: Air Quality Index (AQI) and Multi-Location Air Quality. The remaining three are Pollen Forecast, Pollutant Breakdown, and Fire Risk Index. Together they span the app's four subjects of weather, air quality, pollen, and wildfire risk, and each one is displayed inside the Claude conversation.